# Four decisions before setting up the Microsoft 365 connector in Claude for Government

**Which product do you need?** If members want Claude Desktop to reach their Outlook, OneDrive, SharePoint, and Teams content, set up the Microsoft 365 connector. If they want the add-in for Excel, Word, and PowerPoint, that is Claude for Microsoft 365, a separate product that you set up separately.

**Who registers the application?** The connector depends on an application registered in your Microsoft Entra tenant, with Microsoft Graph permissions approved for the whole tenant. That work takes one of three Entra roles: **Cloud Application Administrator**, **Application Administrator**, or **Global Administrator**. If you hold none of them, find someone who does.

**Which cloud is the tenant in?** The answer determines both the registration portal and the **Azure cloud** field on the Config page.

| Tenant | Register at | **Azure cloud** |
| - | - | - |
| Microsoft 365 GCC | `entra.microsoft.com` | **Commercial** |
| GCC High | `https://entra.microsoft.us` or `https://portal.azure.us` | **US Government GCC-High** |
| DoD | `https://entra.microsoft.us` or `https://portal.azure.us` | **US Government DoD** |

GCC, the standard Government Community Cloud, runs on the commercial Microsoft Entra service, whereas GCC High and DoD use the Azure Government cloud.

**Will you block device-code sign-in?** The application must have **Allow public client flows** set to **Yes**, and that setting also permits the device-code sign-in flow, a flow that attackers can abuse for phishing. The connector works with the flow blocked or unblocked. If you block it, scope the Conditional Access policy to **All resources**. Scoping it to the app registration cannot block the flow, because Conditional Access looks at the resource a token is requested for, not at the client requesting it.